**Requesting a model or context size your plan doesn't include**

Some requests, such as one for a model or context size not included in your plan, can be covered only with usage credits. If a task thread or the main conversation in a Claude Code project makes such a request while usage credits are off, you get "Additional usage credits are required". Sending a further message retries the request once credits are in place. This applies to the Projects public beta, offered on Pro, Max, Ultra, Team, and Enterprise plans.